Every product in an online hardware store has a photo on a web server, and the accessibility team wants alt text for all of them. Their prototype downloads each file and encodes it before calling Claude, a step the developer would like to drop.

The Claude API accepts a URL reference to an image hosted online. The `image` content block gets a source of type `url`, and a text block with the question follows it. In the Anthropic Python SDK:

```python
import anthropic

client = anthropic.Anthropic()
message = client.messages.create(
    model="claude-opus-5-6",
    max_tokens=1024,
    messages=[{
        "role": "user",
        "content": [
            {"type": "image",
             "source": {"type": "url",
                        "url": "https://platform.claude.com/docs/images/vision-example.jpg"}},
            {"type": "text", "text": "Write alt text for this image."},
        ],
    }],
)
```

The store substitutes its own photo addresses. URL sources are not available on Amazon Bedrock or Claude Models on Google Cloud (Google managed); on those platforms the prototype's base64 step has to stay.